**I think the document request template in the client-letter skill explains to the client why a deadline matters, not just the date. Have I got that right?**

You have. The document request template in the `client-letter` skill, part of the legal-clinic plugin in anthropics/claude-for-legal, gives a send-by date and says to explain the reason if there is a deadline. Its example reads: "We need these by [date] so we can file your answer before the court deadline." The letter also lists the documents needed, such as "Your lease agreement", and says how to deliver them: drop them off at the clinic, email them, or bring them to the next appointment. It closes by inviting clients to call the clinic if they lack some documents or aren't sure what is meant.